The Anthropic account team and Anthropic support are the two places to ask when an organization can't turn off the Compliance API. Support is reached at https://support.claude.com. One situation that leads here is a Claude Console organization with Enterprise Frontier Safeguards, which can't disable the API itself because Safety Cases and Access Transparency need it.